**I pinned an SSH client in the admin console, so Claude Desktop always uses that client from the moment it starts, right?**

Not from the moment it starts. After a device moves from its managed profile to an Enterprise Admin Console organization, the two keys that select the SSH client, `sshTransport` and `sshClientPath`, take the console's values, and a key that the console leaves unset gets its default. At each launch, though, no client is pinned until Claude Desktop has downloaded the console's configuration. During that interval, Windows devices connect with the built-in SSH client, while macOS and Linux devices connect with their OpenSSH client, regardless of what the console specifies. Values from the earlier profile or its bootstrap server don't fill the gap.